An MCP toolset in Claude Managed Agents (beta) has `configs`, which set policies tool by tool, and `default_config`, which covers tools without their own policy. Set `auto` (server evaluation) on each MCP tool in `configs`, whether it reads or changes data. A data-changing tool whose changes outside the sandbox cannot be undone should get `always_ask` instead. In `default_config`, set `always_ask`, so that a tool the MCP server adds later, or one with no policy of its own, still waits for approval.